`output_config: {effort: ...}` on a `role: "system"` message with `content: []` is how the Claude API changes effort per message, under the beta `mid-conversation-output-config-2026-07-01`.

```json
{"role": "system", "content": [], "output_config": {"effort": ...}}
```

The new level applies to later turns, and the cached messages survive, whereas editing the top-level `effort` invalidates the messages cache. Timing has one wrinkle: if the message comes after a turn made up only of `tool_result` blocks, the change is held until the next user turn that brings new input.